The tally kept by a developer tuning a Claude-based audiobook chapter titler says the experiment budget is half used, yet several rounds had failed attempts that the tally never counted.

When the Claude API eval hill-climbing loop (`/claude-api hillclimb`) tracks spend against a budget, it never maintains a counter. Cumulative spend is computed from the files that each variant directory (`vN/`) holds, and it has two parts:

- `sum(cost_usd)` over every `vN/results.jsonl`, the per-case results of each round
- the billed `usage` recorded on failed attempts in each variant's `errors.jsonl` sidecar

The second part is included because failed spend is still spend. For the chapter titler, the developer drops the tally and adds up both parts across all rounds to see how much of the budget is gone.